# Troubleshooting: shell scripts that misread Claude Messages API responses

These entries apply to bash scripts that send a non-streaming cURL request to `https://api.anthropic.com/v1/messages` and hold the JSON reply in a variable called `response`.

## Extraction works on short replies and fails on others

**Cause:** The script matches text with `grep` or `sed`. Strings in JSON can include any character, and regex parsing falls apart when a reply contains quotes, escape sequences or several lines.

**Fix:** Parse with `jq`, a command-line tool that extracts fields from JSON.

## The script prints JSON structure where the answer should be

**Cause:** The script treats `content` as a plain string. In a Messages API response, `content` is an array of blocks, each with a `type`.

**Fix:** Iterate over the array, keep the blocks where `type == "text"`, and print each one's `text` field:

```bash
echo "$response" | jq -r '.content[] | select(.type == "text") | .text'
```

This command outputs all text blocks, so it also fixes a script that reads only one block when the reply holds more.

## Token counts cannot be found

**Cause:** The script looks for the counts at the top level of the response. They are nested in the `usage` object as `input_tokens` and `output_tokens`.

**Fix:** Give `jq` the full paths:

```bash
input_tokens=$(echo "$response" | jq -r '.usage.input_tokens')
output_tokens=$(echo "$response" | jq -r '.usage.output_tokens')
```